**Q: Writing the RCP change request for EFS storage. Under what conditions do I need to list a second Anthropic account?**

Add `915198916910` when two things are both true: a workspace on Claude Platform uses a customer-managed encryption key in AWS KMS, and the deny statement in your resource control policy (RCP) covers AWS KMS actions. Anthropic calls that workspace key from this account.

The primary ID is `804820989669`. For customer-owned storage in Enterprise Frontier Safeguards (EFS, currently in beta), Anthropic assumes your IAM roles from that account and then works in Amazon S3 and AWS KMS as those roles. It needs an exception whenever an RCP denies AWS STS actions to principals outside your AWS organization.